The Zoom plugin is a Claude plugin for planning, building and debugging Zoom integrations, kept under `partner-built/zoom-plugin` in Anthropic's knowledge-work-plugins GitHub repository. Among its skills is `meeting-sdk`, which includes a reference file on bot authentication, `references/bot-authentication.md`. That file explains three kinds of token used when bots join Zoom meetings through the Meeting SDK: JWT signatures, ZAK tokens and OBF tokens.